# Change request review: sharing one EFS user profile between two customers

**Request.** A platform team offering Claude with Enterprise Frontier Safeguards (EFS) has an approved user profile for Northwind. A new customer, Fabrikam, is on Anthropic's eligibility list and has a direct agreement with the platform. The team proposes pointing Fabrikam at Northwind's profile "to skip the wait."

**Decision: declined.**

**Reasons.**

- A mark of EFS eligibility covers only the customer it was made for, so the profile can't be reused for Fabrikam.
- The mark also carries a claim. By making it, the platform told Anthropic that it established Northwind's eligibility under the EFS terms and holds the required records, which Anthropic might audit. It made no such claim about Fabrikam.
- Fabrikam's place on the list makes it eligible, but a listing isn't an approval. The platform still has to mark Fabrikam's own profile, and Anthropic may decline even a marked customer.
- The wait being avoided is short, because Anthropic usually decides within seconds.

**What to do instead.** Look up whether Fabrikam already has a user profile, and create one only if it doesn't. Mark it as eligible through the Claude API with the request the team would use for zero data retention (ZDR); for a new profile, a single request can both create and mark. Save the user profile ID on Fabrikam's customer record.

**Reviewer's notes.** Ask whether Fabrikam serves Claude to customers of its own. If so, it needs two user profiles instead of one. Settle the details early as well: a customer's user profile shouldn't change, and where a change is needed, it shouldn't happen more than once in any 30-day period.